**Q: Whenever my chat app flips the request-level `effort` setting for a harder question, cached messages stop being read. I figured that's just the price of changing effort on the Claude API. Is it?**

Not with per-message effort, a beta (`mid-conversation-output-config-2026-07-01`) on supported models and platforms. Changing top-level `effort` does invalidate the messages cache. Per-message effort avoids that by carrying the change inside the conversation, as a `role: "system"` message with empty content:

```json
{"role": "system", "content": [], "output_config": {"effort": "<new level>"}}
```

The new level applies to later turns, and the cached history before it remains usable.

Timing matters in tool loops. If the message follows a turn made up only of `tool_result` blocks, the change does not take hold right away. It waits until the next user turn that brings new input.